Omar administers CentOS 9 servers for a logistics company. A colleague has asked him to prepare one for a program that joins Zoom meetings, and he wants to know whether any extra package sources must be switched on.

They must. The Meeting SDK Linux reference in the partner-built Zoom plugin (anthropics/knowledge-work-plugins) has a step labelled "Enable required repos (CentOS 9)":

```bash
sudo dnf config-manager --set-enabled crb
sudo dnf install epel-release epel-next-release
```

The first command enables the `crb` repository, and the second installs the `epel-release` and `epel-next-release` packages. In the reference, this step comes after the build essentials and before the XCB libraries. Although the surrounding instructions cover CentOS 8/9, the label names CentOS 9, so the step applies to Omar's Zoom Meeting SDK machine.